Rui shipped a new tool to his ticketing server two hours ago, but his open Claude Code session still shows the old set. The office network has been cutting long-lived connections all day.

His server uses the Model Context Protocol (MCP) at revision 2026-07-28. On the v2 MCP runtime, the only one in Claude Code v2.1.323 or later, Claude Code receives `list_changed` notifications (a server's signal that its offerings changed) from such a server over a stream that it holds open. Claude Code reopens the stream when it closes. If it keeps closing, Claude Code can wait about six hours before the next try, or stop trying for that connection.

Until the stream reopens, Rui keeps the last fetched tools, prompts, and resources. To get the new tool sooner, he opens `/mcp` and reconnects the server.